**Reading a Sentry issue's trend, releases and activity**

An issue's 24h and 30d series arrive in the `stats` field when that one Sentry issue is fetched. The same response includes `firstRelease`, `lastRelease`, `activity` and `userReportCount`. Removing the issue uses the identical URL with the `DELETE` method, which works asynchronously. Anthropic's claude-tag-plugins repository records both behaviors in the endpoint reference of its `sentry-api` skill, with `{org}` as the organization slug and `{issue_id}` as the numeric issue ID:

```
GET /api/0/organizations/{org}/issues/{issue_id}/
```